**Citations, charts, length and links in the 5-Minute Final Review**

The 5-Minute Final Review in the earnings-analysis skill (Anthropic's anthropics/financial-services repository) is a last check on an earnings update before it is sent. It spot-checks 3-4 figures or tables to see that each has a source with a clickable hyperlink, and it tests 3-4 hyperlinks with Ctrl+Click. The review confirms that all 8-12 charts are embedded, numbered and captioned, and that the report runs 8-12 pages (not 6, not 15).